**Should my URL policy return False to block a site?**

*I wrote `return False` in the `url_policy` function for the beta browser toolset in Anthropic's Python SDK. Is that the right way to refuse?*

Refusal is an exception, not a boolean. Return nothing to allow the URL, and raise `ToolError` to refuse it. Claude then reads the error's message, and `navigate` doesn't run.

```python
from anthropic.tools import ToolError
from anthropic.tools.browser import BetaURLContext


def url_policy(context: BetaURLContext, url: str) -> None:
    if not is_allowed(url):
        raise ToolError(f"blocked: {url} is not on an allowed host")
```

Here `is_allowed` is your own function, returning `True` for permitted URLs. In TypeScript, throw `ToolError`, and import it along with `BetaURLContext` from `@anthropic-ai/sdk/helpers/beta/toolsets`.